Recall is the score in Claude Code's `/eval-builder` (public beta) that reports how many known bugs `/code-review` caught. Each bug is one finding, and a single pull request can have more than one. A bug counts as caught when more than half of its pull request's reviews give it a severity of important. A result line looks like this:

```text
Recall      3 of 4 findings caught
```